**Finish one setting, then start the next**

Given a sample of requests and three effort settings to compare on the Claude API, run all requests at the first setting, then all at the second, then all at the third, never reshuffling the sequence. Interleaving settings is avoided. The purpose is that prompt cache reads line up between settings. Should the cache meters still diverge materially, disclose it and give more weight to output-side cost when reading the effort sweep.